A recipe assistant calls Claude through the Messages API and lets it search the web. Answers keep drawing on two low-quality content farms, and the developer's workaround is a line in the prompt asking Claude to ignore them.

The Messages API has a setting for this: web domain restrictions. The developer sets a domain list directly on the `web_search` or `web_fetch` tool in the request. There are two fields to choose from. `allowed_domains` names the only hosts that the tool can reach, and `blocked_domains` names hosts that it can never reach.

Since the recipe assistant only needs to exclude two sites, `blocked_domains` on the `web_search` tool fits. If the request also includes `web_fetch`, the developer sets a list on that tool as well. The feature has Available status in the Messages API for all models and needs no beta header there.